**Where can I find outside firms to help my company deploy Claude everywhere?**

The Claude Marketplace on claude.com has a service partners page for that purpose. It presents the listed firms as certified experts that an organization can bring in to roll Claude out across the entire organization. The "All partners" directory on that page shows 420 partners. Each listing carries a tier label such as Global Premier, Preferred or Select. Accenture, for example, is labeled Global Premier, while 10K Advisors, Accedia and adesso SE are labeled Select.